An organization that does not aggregate its transactions in TRES Finance gains nothing from one particular export: the result will either be empty or match the Transaction Ledger (`BASIC_RAW_TRANSACTIONS`) exactly. Only organizations that apply rollup rules, which aggregate transactions, have a use for it. According to the tres-report-advisor skill in the TRES Finance plugin for Claude Code, that export is the Rollup Breakdown report, API type `ROLLUP_BREAKDOWN`.